**Why retired models are missing from the Claude API model list**

A plain call to `GET /v1/models` in the Claude API shows no retired models, because the unfiltered list covers only the `active` and `deprecated` stages. Seeing retired ones means asking for `retired` by name. A request may name as many as three stages, and a model matching any one of them is returned. The optional List Models query parameter that carries these values is `lifecycle[]`.

```bash
curl -g "https://api.anthropic.com/v1/models?lifecycle[]=deprecated&lifecycle[]=retired" \
    -H 'anthropic-version: 2026-10-21' \
    -H "Authorization: Bearer $ANTHROPIC_API_KEY"
```